Before a litigation timeline can be built, Claude needs to know where documents live, how to head the output and when to flag privilege. Those answers sit in the plugin configuration CLAUDE.md: `## Landscape` lists in-house document sources, `## Case theory` and `## Document review` cover a firm associate's platform and custodians, `## Outputs` holds the work-product header, and `## Decision posture` holds the rule for flagging privilege. Reading this file, together with any prior `chronology.md` and the user's in-session uploads or paths, is the common first load of the `/chronology` skill in the litigation-legal plugin of Anthropic's claude-for-legal repository, whichever mode is running.